**Briefing: BAMAgent**

**What it is.** BAMAgent is the internal platform that the investment firm Balyasny Asset Management (BAM) built to deploy AI agents securely into approved enterprise workflows. Agents on it get the tools and systems they need and nothing beyond those.

**Status.** In an interview Anthropic published on September 17, 2026, BAM Chief AI Officer Charlie Flanagan said the firm had been building the platform for six months and that it supported thousands of autonomous agents working 24/7.

**How it differs from chat.** BAM's chat platform helps people take in and synthesize information. Flanagan described BAMAgent as the next step: it performs multi-step research and analysis lasting hours or days, with agents working in parallel. It can build and maintain a company research package, prepare for an earnings or macro event, or turn new evidence into financial scenarios.

**What a run involves.** The agent plans the work, uses approved internal systems, runs the analysis and checks its intermediate outputs. It then returns a research artifact, a model or a decision-support package that a person can review.

**Model choice.** Claude Fable 5 is the preferred model for the planning and analysis stages. Flanagan's reasoning was that a mistake at that point flows through every deliverable that follows. BAM therefore wants the strongest available model deciding how to break down a problem, which evidence matters and how to reconcile conflicting signals.

**Flanagan's wider argument.** He said the direction of travel is toward more capable agents taking longer-running, multi-step actions, and that this "makes governance more important, not less." In his view, every enterprise should be developing a strategy to move toward a hosted-agent model, meaning one that allows enterprise management and enforcement while maximizing agents' utility for users.